**Q: Is there a way for each session of my Bedrock agent to mount its own S3 skills folder? I don't know the session IDs when I write the Terraform.**

Yes. In the Anthropic Terraform provider's `anthropic_beta_bedrock_agent` resource, which defines a Managed Agents agent on Amazon Bedrock, a folder name in `skills.s3_mount.s3_uri` can be the template variable `{session_id}`. Send those characters as written, and the service replaces them with each session's own ID when that session is created.

```terraform
skills = [{
  s3_mount = {
    mount_path = "/mnt/skills"
    region     = "us-east-1"
    s3_uri     = "s3://bucket/folder/{session_id}/"
  }
}]
```

The limit of 1024 characters on `s3_uri` applies with any `{session_id}` filled in.